**Chatway's Shopify support plugin for Claude: what's in the package?**

Shopify Customer Support by Chatway contains one connector and six skills. The connector is named Chatway and connects to `mcp.chatway.app`. The skills are:

- `chatway-ai-reply-assistant`, for drafting and sending customer replies
- `chatway-connect-channels`, for connecting messaging channels and email to a Chatway inbox
- `chatway-customer-context`, for a customer's history and past interactions
- `chatway-real-time-events`, for subscribing to Chatway MCP Events and handling their callbacks
- `chatway-shopify-orders`, for order, shipping and refund questions
- `chatway-shopify-pre-purchase`, for unresolved questions that shoppers ask before buying

All seven items appear under "What's included" on the plugin's Claude marketplace page.